In the logs of a knitting pattern generator, every file request from Claude looks alike, because only the tool's name gets printed. The developer had planned one route per tool name and cannot see how to separate a read from a write.

Claude's text editor tool on the Claude API uses a single name, `str_replace_based_edit_tool`, for all of its operations. The difference sits inside the `tool_use` block, in the `input` object:

```json
{
  "type": "tool_use",
  "id": "toolu_01A09q90qw90lq917835lq9",
  "name": "str_replace_based_edit_tool",
  "input": {
    "command": "view",
    "path": "mittens.txt"
  }
}
```

The `command` field holds one of four values: `view`, `str_replace`, `create` or `insert`. The `path` field of the same input names the target. Routing and logging should therefore read `command` and `path`. This applies to tool type `text_editor_20250728`, which serves Claude 4 and later models.